**Ending a trial of a different model in one channel**

After a Slack channel has tried its own model, returning it to the workspace's choice takes an explicit reset. Dropping the field from later requests doesn't work, since an omitted setting keeps its stored value. The reset is a `null`:

```json
{"settings": {"model": null}}
```

The same approach works for a workspace, and `instructions` can also be cleared with blank text. A restricted pool and `reply_mode` are exceptions with separate rules. This applies to the beta Claude Tag API, available only to Claude Enterprise organizations.